**Q: As an admin with usage analytics turned on, what can I see about developers picking up our Claude Code settings?**

With usage analytics on, Anthropic records each time Claude Code downloads your Enterprise Admin Console settings. Claude Code downloads them at three points: when the developer signs in, at each start, and every hour while a session is open.

Each record includes the developer's Claude account ID, the time of the download, and the Claude Code version. Your organization's administrators can see these records next to the developer's name and email. When you send developers their sign-in instructions, tell them that administrators can see this.